Only one workload in a moving company's cluster, the quote-email drafter, should be able to use the Claude API. Its Kubernetes service account is `inference-worker` in namespace `inference`, and the cluster is already registered with Anthropic as a token issuer.

A federation rule in Workload Identity Federation (WIF) expresses this. It matches the token's `sub` claim and the audience set on the projected token, then maps the token to an Anthropic service account:

```json
{
  "name": "onprem-inference",
  "issuer_id": "fdis_...",
  "match": {
    "subject_prefix": "system:serviceaccount:inference:inference-worker",
    "audience": "https://api.anthropic.com"
  },
  "target": {
    "type": "service_account",
    "service_account_id": "svac_..."
  },
  "workspace_id": "wrkspc_...",
  "oauth_scope": "workspace:developer",
  "token_lifetime_seconds": 3600
}
```

`issuer_id` refers to the registered cluster. Keep the `audience` matcher: without it, the rule also matches the cluster's default-audience tokens, which every pod already has. The values can be entered in the Claude Console wizard or sent to the Admin API.